Orchestrator-workers is a pattern in which an orchestrator LLM breaks a task into subtasks for worker LLMs, and the Claude Cookbook recipe of December 19, 2024 advises against it in certain cases. Simple tasks with a single, clear output are one such case, because the added complexity isn't justified. Latency-critical applications are another, since the pattern makes multiple API calls and those calls add overhead.